A smart-greenhouse controller calls Claude Managed Agents (beta) over plain HTTP. When refused, it reads a header value of `4`, treats it as milliseconds, tries again almost at once and is refused again.

Going over a Managed Agents rate limit returns status `429` with an error body whose inner type is `rate_limit_error`:

```json
{
  "type": "error",
  "error": {
    "type": "rate_limit_error",
    "message": "..."
  },
  "request_id": "req_..."
}
```

The response also carries a `retry-after` header, and its unit is seconds. A value of `4` means waiting four seconds before sending the request again, so the controller's sleep call needs that conversion fixed.

Moving these calls to the Anthropic SDK removes the hand-written logic, because the SDK reads `retry-after` and retries automatically.